The agent behind a community radio station's scheduling tool has written next week's running order to `/mnt/session/outputs/`. The station's server now needs that result on its own disk so that presenters can print it.

In Claude Managed Agents (beta), such outputs are fetched through the Files API: list the files scoped to the session, pick an ID, and download it. In Python:

```python
files = client.beta.files.list(
    scope_id="sesn_abc123",
    betas=["managed-agents-2026-04-01"],
)

content = client.files.download(files.data[0].id)
content.write_to_file("output.txt")
```

The listing uses `client.beta.files.list` with the beta header because the `scope_id` filter requires it, while the download uses `client.files.download`. Calling `write_to_file` saves the content as `output.txt`. This example takes the first entry, and each entry's `filename` helps the server pick the right one when there are several. If the running order is not listed yet, the server lists again after a short delay.